**Naming unsafe content types for a social media moderator in Python**

Crimes, sexual material, self-harm, hate and conspiracy theories are among the content types a social media platform might treat as unsafe when it moderates with Claude. Weapons, privacy, intellectual property and specialized advice also appear. Anthropic's Python example collects twelve such labels, which a developer can customize, in a list called `unsafe_categories`:

```python
unsafe_categories = [
    "Child Exploitation", "Conspiracy Theories", "Hate",
    "Indiscriminate Weapons", "Intellectual Property", "Non-Violent Crimes",
    "Privacy", "Self-Harm", "Sex Crimes",
    "Sexual Content", "Specialized Advice", "Violent Crimes",
]
```